The digital badge for Claude certifications goes to people who pass one of the exams available to Claude Partner Network members. According to Anthropic, the proctored, identity-verified exams and the badge let a services firm show that its practitioners can design and deliver Claude solutions for clients. The exams themselves are delivered through Pearson Professional Assessments.